Two helpdesk bots at a regional internet provider each have their own private link to Claude, and the second was installed under the name `support-tunnel`. A developer pastes a repair command unchanged and notices that it points at the wrong install.

Repair procedures for Claude Enterprise MCP tunnels share default rules that hold unless a step says otherwise:

- **Helm:** commands use `values.yaml` and the name `mcp-tunnel`.
- **Docker Compose:** commands run in the install's deployment directory.
- **Another install name:** that name replaces `mcp-tunnel` in each step and command, including those in linked procedures.
- **Argo CD or `kubectl apply`, including Kustomize:** follow the Helm instructions wherever the tool has none of its own.

For the second install, the developer therefore writes `support-tunnel` wherever `mcp-tunnel` appears. A research preview tunnel needs release 3.0.0 or later for these procedures to apply.